When a Claude Enterprise member is approaching their spend limit, the time to respond is before the limit blocks them. An admin has three options. Contacting the member is one. If the member has already asked for more, the pending increase request can be approved with `POST /v1/organizations/spend_limit_increase_requests/{id}/approve`. The cap can also be raised directly through the Spend Limits API with `POST /v1/organizations/spend_limits`. Either API call needs an Enterprise Admin API key with the `write:spend_limits` scope.